**Questions and answers: automating Claude apps gateway on ECS Fargate**

Claude apps gateway is a private HTTPS endpoint that signs developers in through an identity provider and sends their Claude Code requests to Claude models on Amazon Bedrock. These answers concern the automation in `examples/gateway/aws` of the `anthropics/claude-code` GitHub repository.

**Is the bundle production-ready?**
No. It is a working example for customer-managed infrastructure, made up of `setup.sh`, `gateway.yaml.example`, a `Dockerfile` and `terraform/`. Review it and adapt it to your environment before relying on it.

**Do `setup.sh` and `terraform/` build different things?**
They cover the same ECS Fargate scope. The script runs the provisioning steps, and the Terraform directory declares them.

**What is the order of operations with Terraform?**
Start with a targeted apply for the Amazon ECR repository that stores the gateway image. Build the image and push it there. Finish with the full apply.

**Our service ran several tasks, and after re-running `setup.sh` it runs one. Why?**
The script resets the count to 1 unless told otherwise. Before any re-run against a deployed service, set the `DESIRED_COUNT` variable to the service's task count.

**Does a finished deployment mean developers can sign in?**
Not yet. Claude Code's `/login` cannot reach the gateway until the gateway URL is on the developer's machine. An administrator deploys the full managed settings snippet to each device through mobile device management (MDM), with `forceLoginMethod`, `forceLoginGatewayUrl`, and the `parentSettingsBehavior: "merge"` opt-in.